**Q: I'm a project lead on a team that's rolling out Claude for a client, and I don't write code. Is there a Claude certification that fits someone like me?**

A: The credential to look at is Claude Certified Associate: Foundations, one of the three certifications that Anthropic added to the Claude Certification Program on July 23, 2026. It validates practical, everyday use of Claude and is meant for anyone working on Claude-related projects. Anthropic says it applies to a wide range of roles, naming consultants and project leads, and that it covers people with business expertise as well as those with technical expertise. A project lead on a Claude rollout is therefore among the people it was designed for.